Kwame wanted Claude Code to review a billing script only when the first of the month falls on a Monday. He supplied this schedule, and the review is now due every Monday:

```text
0 9 1 * 1
```

Claude Code's `CronCreate` tool, which schedules session-scoped tasks from 5-field cron expressions, follows standard vixie-cron semantics. When both day-of-month and day-of-week are constrained, a date matches if either field matches. Kwame's expression therefore means 9am on the first of each month and also 9am on every Monday.

Day-of-week is numeric: `0` or `7` is Sunday, and the numbers run through `6` for Saturday, which makes `1` Monday. To schedule by one kind of day only, leave the other field as `*`. `0 9 1 * *` matches just the first, and `0 9 * * 1` matches just Mondays.